**Quick check: `mcp-proxy` vs. `mcp-gateway` in Claude Platform MCP tunnels. Two services?**

One service, two names. Both refer to the proxy, Anthropic's routing component that terminates inner TLS and forwards requests to your MCP servers. The name you see depends on where you look:

| Where | Name |
| --- | --- |
| Container image | `mcp-proxy` |
| Compose service | `mcp-proxy` |
| Helm container | `mcp-proxy` |
| Config path inside the container | `/etc/mcp-gateway/config.yaml` |
| Helm values prefix | `gateway.config.*` |

Setting a `gateway.config.*` value in Helm therefore configures the `mcp-proxy` container, and there is no additional gateway to deploy. The other container in the tunnel stack is cloudflared. MCP tunnels on Claude Platform are in research preview.